# Decision guide: where an eval attempt's outcome belongs

A runner using the `/claude-api build-eval` layout for a Claude app has three destinations: `results.jsonl` for per-case scores, `traces/<id>_rep<k>.json` for transcripts, and the `errors.jsonl` sidecar. When an attempt ends, the first question is whether it produced an output that can be scored.

| What happened | Where it goes |
|---|---|
| The app answered and the grader scored it | `results.jsonl`, `status` of `ok` |
| The response hit `max_tokens` | `results.jsonl`, `status` of `truncated` |
| The API still errored after retries | `errors.jsonl` |
| A tool raised an exception | `errors.jsonl` |
| The case exceeded its wall-clock ceiling | `errors.jsonl` |
| The grader crashed | `errors.jsonl` |
| The served model was not the requested one | `errors.jsonl` |

Truncated responses stay in the results, but they receive special treatment. The report tallies them and drops them from the means, so an answer that was cut short is not marked as incorrect.

The five error cases must stay out of `results.jsonl` for two reasons. Resume logic skips any `(case, rep)` pair, meaning a case and its repetition number, that already has a row, so an error row would block that case from ever running again. The row would also charge an infrastructure fault to the model's score.

In the sidecar, write a single line for each failed attempt. Include the failure class and how many retries occurred, and add `model` and `usage` whenever the call got far enough to complete. These failures remain visible to readers, since the report places each variant's error count next to its case count.